**Personal preferences that follow you across projects**

You may have preferences that Claude Code should respect in every project you open but that your teammates don't need to adopt. Putting them in the shared memory file at a project's root would hand them to the whole team. Claude Code has a separate memory file for one person, kept in that person's configuration folder and applied to all their projects: the user-level CLAUDE.md.